Session recaps in Claude Code are normally governed by the `awaySummaryEnabled` setting and a toggle in `/config`. An environment variable outranks both of them: `CLAUDE_CODE_ENABLE_AWAY_SUMMARY`. To get recaps even though `awaySummaryEnabled` is `false`, set it to `1`. To suppress recaps regardless of the toggle's position, set it to `0`.

```bash
export CLAUDE_CODE_ENABLE_AWAY_SUMMARY=1
claude
```